The live preview is a core requirement of the `playground` skill in Anthropic's claude-plugins-official repository. In every playground, the HTML explorer that the skill builds, the preview must update instantly on each control change, and there is to be no "Apply" button. A preview that doesn't update instantly appears in the skill's list of common mistakes, with the fix that "every control change must trigger immediate re-render".